**Skipping to the final tool-use message in TypeScript**

When a TypeScript application has no use for the intermediate messages of Claude's tool-use loop, it can go directly to the last one. With the Anthropic TypeScript SDK, you apply `await` to the beta tool runner object that `client.beta.messages.toolRunner` returns. Below, `client` is an `Anthropic` instance and `getWeatherTool` is a previously defined tool.

```typescript
const runner = client.beta.messages.toolRunner({
  model: "claude-opus-5-6",
  max_tokens: 1024,
  tools: [getWeatherTool],
  messages: [{ role: "user", content: "What's the weather like in Paris?" }]
});

const finalMessage = await runner;
for (const block of finalMessage.content) {
  if (block.type === "text") {
    console.log(block.text);
  }
}
```